**What does `deep-researcher` do at the end of the onboarding command?**

*Saw someone type a word after `/claude-api managed-agents-onboard` in a demo. Is that the name they're giving their new agent?*

No, `deep-researcher` is the name of a quickstart template. The command accepts a template name as its argument and onboards you to Claude Managed Agents, Anthropic's hosted agent product, from that template:

```
/claude-api managed-agents-onboard deep-researcher
```

Knowing a template name in advance is optional. If you run the command with no argument, you get the regular interview, and after you describe the job, a template that fits it is offered once before the interview continues.